When a mapping company merged with a surveying firm, its reporting developer ended up with two Claude setups. The mapping side builds on Claude Platform through a Claude Console organization, and the surveying side uses Claude Enterprise on claude.ai. He would like to learn one reporting interface, not two.

The Usage and Cost Analytics API, which is in beta, is the one that fits. Anthropic has three APIs for usage and cost data, and the product an organization uses decides which it can call and with which key. This one alone is open to both products; the two legacy APIs each cover just one. The credentials still differ. The Claude Console organization authenticates with an Admin API key (`sk-ant-admin01-...`) or another Admin API credential, and the Claude Enterprise organization authenticates with an Analytics API key.